`vault_credential_id` and `vault_id` both appear in the data of every `vault_credential.*` event in the Claude API's beta webhooks. The first is the ID of the vault credential that triggered the event, and the second is the ID of the vault that owns this credential. The data also holds `organization_id`, `workspace_id` and the deprecated `id`, which `vault_credential_id` replaces.

```json
{
  "type": "vault_credential.refresh_failed",
  "organization_id": "<organization ID>",
  "vault_credential_id": "<vault credential ID>",
  "vault_id": "<owning vault ID>",
  "workspace_id": "<workspace ID>",
  "id": "<vault credential ID, deprecated field>"
}
```